**Finding a Linear team when all you have is its short code**

Priya has just joined a startup as a platform engineer. Her script needs the engineering team's record from Linear, but the only handle she has is the three letters at the front of every ticket, ENG. She assumes she must hunt for a long internal ID first.

She doesn't. According to the linear-api skill reference in Anthropic's claude-tag-plugins repository, the `team(id)` field of the Linear GraphQL API accepts either a UUID or the team's key:

```graphql
{ team(id: "ENG") { id key name } }
```

To see every team, she can call `teams(filter, first)`. Creating, changing and removing teams is done with `teamCreate(input)`, `teamUpdate(id, input)` and `teamDelete(id)`. The key is a convenience for reading only: mutations always want UUIDs, and a `teamId` input does not accept a key, so Priya keeps the `id` that the query returns.